**A `success` result that is really a failure**

A rate limit or failed sign-in can end a Claude Agent SDK loop while the `ResultMessage` still reports the subtype `success`. What reveals the failed API request is `is_error` being `true`. Code that skips this check may treat error text, or an empty string, as the agent's answer, because both travel in the same field, `result`. The error subtypes do not have that field at all.

```python
from claude_agent_sdk import ResultMessage

def report(message: ResultMessage):
    if message.subtype != "success":
        print("Stopped:", message.subtype)
    elif message.is_error:
        print("API request failed:", message.result)
    else:
        print(message.result)
```